**Matching files by pattern (TypeScript Agent SDK)**

An agent that needs to find files matching a pattern quickly, however large the codebase is, has a built-in tool for it in the TypeScript Agent SDK. That tool is `Glob`. A call must supply the `pattern` string and may add a `path` string, as defined by the `GlobInput` type:

```typescript
const input: GlobInput = {
  pattern: "**/*.ts",
  path: "src",
};
```